**MCP tunnels: platform matters, environment type doesn't**

MCP tunnels give a Claude Managed Agents (beta) agent a way to reach a private MCP server. They are in research preview and need an access request. Their availability is tied to the platform: only the Claude API offers them. On the Claude API, they work with a cloud environment or a self-hosted sandbox alike. On Claude Platform on AWS or Claude Models on Google Cloud (Anthropic managed), neither environment option makes them available.